**Create Bundle Credential (Claude Tag)**

Create Bundle Credential is an endpoint in the Claude Tag beta organization API that adds a credential to a Bundle.

```
POST /v1/organizations/claude_tag/bundles/{bundle_id}/credentials
```

Sessions that use the Bundle can then reach the credential's hosts and paths with any HTTP method, and Claude Tag adds the credential to those requests. There is a limit in an Anthropic-hosted environment: this does not apply to Claude's fetch tool, or to API requests and Git operations on GitHub.